**Why a tool loop compacts through a method call (Anthropic TypeScript SDK)**

A beta tool runner makes a series of API requests as it loops, so a standing instruction to summarize the conversation would fire on every request. For that reason the runner does not let you set the `compaction` param at all. What a loop needs is a compaction at a moment you pick, and `runner.compactBeforeNextTurn()` provides it. The method requires the `compact-2026-09-04` beta, which you include in the runner's `betas` array yourself.